**Q: Our team has a budget template with its own fonts, colors and number formats. If I hand it to the Excel demo agent from claude-agent-sdk-demos, I assume my template's style wins over the skill's house rules. Right?**

That is what the instructions say. When updating a template, the demo's `xlsx` skill tells Claude to study the existing format, style and conventions and to match them exactly. It also says never to impose standardized formatting on files that already have established patterns.

The precedence is stated outright: "Existing template conventions ALWAYS override these guidelines." If your template's conventions conflict with the skill's own formatting guidance, Claude is instructed to follow the template.